SWE-bench Pro costs on Anthropic's 482-problem subset follow the metering applied to a Claude Platform customer's organization. A request's tokens fall into two groups under prompt caching: the prior prompt is counted as a cache read, and the tokens new to that request are counted as a 5-minute cache write. The token counts were drawn from the usage records of the runs themselves, and Anthropic checked them against a customer ledger.